**Using Claude prompt caching effectively**

Effective prompt caching in the Claude API rests on two steps. The first is identifying which parts of an application's requests stay consistent across multiple calls. The second is placing cache breakpoints, the blocks marked with `cache_control`, strategically so that reuse is as high as possible and cache invalidation as low as possible. Invalidation happens whenever content up to and including a breakpoint changes, which forces Claude to reprocess it.